**Do I really have to wait for a real risk alert to learn whether email works on my self-hosted Claude Managed Agents server?**

There is a test command, so you don't need to wait. The `check-mail` subcommand of the `cma-server` binary sends a test email, and you run it inside the server's container:

```bash
cma-server check-mail -config /etc/cma-server/config.yaml -to user@example.com
```

Use the binary's full path: `/opt/cma-server/bin/linux_amd64/cma-server` on Docker Compose (`linux_arm64` on an Arm host), or `/usr/local/bin/cma-server` on Kubernetes. Replace `user@example.com` with a recipient's address, and repeat the command for each recipient. The output says whether the SMTP server accepted the email.